The start condition in Anthropic's Python example of background compaction (beta, Claude API) has three parts: the conversation exceeds `COMPACT_AT_TOKENS`, the turn is not the last, and no compaction request is pending. Size includes output tokens because the next request resends the reply. The value 2000 is deliberately low so a short conversation compacts; real applications set it near their actual input budget.

```python
COMPACT_AT_TOKENS = 2000

conversation_tokens = response.usage.input_tokens + response.usage.output_tokens
if (
    conversation_tokens > COMPACT_AT_TOKENS
    and turn < len(QUESTIONS)
    and pending is None
):
    sent = len(history)
```